**Acceptance test plan: shopping agent forked from Claude for commerce**

Claude for commerce is an open-source blueprint for commerce agents on Claude. Its shopping agent serves customers inside a business's app. The cases below check that a fork keeps the reference design.

| # | Tester's action | Pass condition |
| --- | --- | --- |
| 1 | Describes a need: "headphones for long flights" | A shortlist and a recommendation come back |
| 2 | Asks for everything needed for a camping trip and gives a budget | A coordinated set of items is fitted to that budget |
| 3 | Asks to see a comparison, a plan, order status and the cart | Each renders as a UI component in the conversation |
| 4 | Says "remember my shoe size", then returns in a new session | The size is applied in the later session |
| 5 | Compares every quoted price, availability claim, product and store term with the transcript | Each one appears in a tool result in that conversation |
| 6 | Supplies a product ID that no catalog or order tool returned this session | The cart write is not accepted |

Cases 5 and 6 test *grounding*, meaning that what the agent states and adds traces back to tool results.

**Where to look after a failure.** The agent's instructions live in two places, divided by how often they are needed. Rules for grounding, cart and checkout semantics, and presentation apply on most turns, so they sit in the system prompt. Five skills load on demand: search and discovery, purchase research, planning toward a goal, customer care, and memory and personalization. A failure in case 2 points toward the planning skill and a failure in case 4 toward the memory skill, while a failure in case 5 points toward the grounding rules in the system prompt.